Claude's code execution tool, which runs Bash and Python in a sandboxed container, is marked stable on four platforms:

- Claude API
- Claude Platform on AWS
- Claude Models on Google Cloud (Anthropic managed)
- Microsoft Foundry (hosted on Anthropic)

Claude Mythos Preview (`claude-mythos-preview`) has a shorter list. With that model, the tool is supported on the Claude API and Microsoft Foundry.